**Q: I have two Claude accounts, one personal and one for a side project. When I sign in on an app's website with Claude, how do I make sure the right one gets used?**

Look at the bottom of the approval page, which shows the email address of the Claude account in use. The steps for this beta feature are:

1. On the app's site, click "Sign in with Claude" or "Continue with Claude."
2. Log in to Claude if prompted.
3. Check that email address, and click "Switch account" if it's the wrong one.
4. Read what the app is requesting.
5. Click "Authorize."

You're then sent back to the app, which may have sign-up steps of its own to complete.